The dispatcher in self-hosted Claude Managed Agents is a component of the `cma-sandboxes` Helm chart. It polls the server for work and assigns every session a sandbox pod of its own. Inside that pod, a worker runs the agent's shell and file tools. On Kubernetes, the chart places both the dispatcher and the sandbox pods in the namespace `cma`, apart from the servers, which the other chart runs in `cma-server`.